Hannah's support-playbook folder for agents holds 80 reference files. Before serving it from an MCP (Model Context Protocol) server, she estimates 80 network requests for every conversation and considers merging everything into one huge file. The MCP Skills Extension, SEP-2640 (created 2026-04-23), has no archive form, so a skill with many supporting files does cost one round trip per file. Her estimate is still too high, because hosts retrieve files only as they are needed. The cost scales with the files that a session actually uses, not with the size of the skill, so a session that needs `SKILL.md` and two references reads three files. Hannah can keep her folder structure. The other cost of having no archives is that executable bits and symlinks have no representation, so her skill should not rely on either.